**Which Grafana role a service account needs**

Managing users, datasources or service accounts in Grafana falls to the `Admin` role. Creating or editing a dashboard, annotation or silence falls to `Editor`. Reading dashboards and running datasource queries needs only `Viewer`. On a particular folder the effective access may be wider or narrower than the org role, since permissions set at folder level can grant more or less. The grafana-api skill in Anthropic's claude-tag-plugins repository describes these three service account roles in its notes on permissions.